**I'm new to this. I only want Claude to read a few URLs and look up some sources. Do I really need to set up browser automation?**

Probably not. For reading pages that you can point Claude to, the web fetch tool is the lighter option, and for finding sources on the web there is the web search tool. Both are server tools, which means the Claude API runs them for you and you have no browser to operate. The browser use tool (`browser_toolset_20260801`) asks more of you, since your application must run a browser and execute each call itself. Reach for it when Claude has to act on webpages, or when the pages build their content with JavaScript.